**If the API can't read one chat's tags, does List chats just skip that chat or send `{}` for it?**

Neither. The Claude Enterprise Compliance API answers with a 503 error when it can't read a chat's tags, and on List chats a single such chat fails the entire page of results. You get no partial page to salvage. Get chat messages also returns `tags`, so a request there can hit the same 503.

Retry the request with backoff, meaning you wait between attempts. In a paginated export, repeat the request for the failed page before moving on, so that the other chats on that page aren't left out.